The Adobe Workfront listing in the Claude marketplace presents the plugin as a way to make Adobe Workfront a native part of the user's AI workflow. It calls the result "an AI-powered work management agent". According to the listing, this agent helps users stay on top of deadlines, surface risks and move work forward faster.